A product manager at an invoicing software company, Olu, keeps hearing the same request from customers who build on Claude: they want ready-made tools for his company's service. He wonders whether publishing such a package is reserved for some select group, or whether his own engineers are allowed to do it.

They are allowed. The package he has in mind is an MCP Server, the part of Model Context Protocol (MCP) that wraps an outside service and provides pre-built tools. Anyone can create an MCP Server implementation. Service providers often create official MCP implementations themselves; AWS, for example, might release its own official MCP Server with tools for its various services. Olu's team can do the same for the invoicing service. Customers' servers would then act as MCP Clients, connecting to it and using its tools without writing the definitions.